`Requests sent from a sandbox with restricted network access are not allowed to set` is the start of a 403 message from the Claude API. It is returned for vault credential requests that come from a `limited` cloud sandbox in Claude Managed Agents (beta) and fail because of what they set in `auth`. In C# and Go that field is named `Auth`. The fix is moving the request out of the sandbox.